**`inferenceBedrockAwsDir` in Claude Desktop on 3P**

`inferenceBedrockAwsDir` (**AWS config directory**) is a string key, available since version 1.2581.0, for Claude Desktop on 3P (third-party inference) with Amazon Bedrock. It names the folder that holds the AWS config and credentials files. When no bearer token is set, it defaults to `~/.aws`. The files should be regular files, not links, and should sit in a folder of their own. Any `credential_process` program should be kept in a place where the user cannot write.